**A Zoom Video SDK feature isn't working on my account. What should I check first?**

Three questions come first, according to the licensing reference in the video-sdk skill of the Zoom Plugin for Claude, a partner-built plugin in Anthropic's knowledge-work-plugins repository. Start by asking whether the account is enabled for Video SDK at all. Next, find out which plan and entitlements are enabled for the account. Finally, check whether you are using UI Toolkit features that require paid add-ons, such as recording, phone or captions. The reference lists these same three questions for license problems too, such as working out how to assign a Video SDK license to a user.